**Briefing: questions to settle before using the Rally MCP plugin**

This briefing concerns rally-mcp, the Claude marketplace plugin for Rally's MCP server, and is for a research team whose interest is interviews and participant messages.

*What will the assistant be able to see?* The plugin's listing says that all access follows the user's existing Rally permissions. In its words, "your assistant sees only what your account is authorized to view."

*Which tools relate to interviews?* Tools are the named operations that the plugin gives the assistant. Two of the interview names begin with "get": `get_interview` and `get_interview_brief`. The other three name changes to a session: `add_interview_guest`, `change_interview_host` and `cancel_interview`. The plugin also lists `get_my_availability` and `get_current_user`.

*Which tools relate to messages?* The messaging group includes `draft_message`, `edit_study_message_template` and `cancel_message_campaign`, along with `get_participant_email_activity`.

*Does Anthropic guarantee that these tools behave as their names suggest?* It does not. The marketplace listing states that Anthropic cannot verify that developers' tools will work as intended, and that it does not control which tools developers make available.

*Could the tools be different later?* Anthropic also cannot verify that they won't change, according to the same notice.

*What does the listing ask users to do?* Its warning is direct: "Only use plugins from developers you trust." A team considering the Rally MCP plugin is asked to make that judgment about the plugin's developer.